Two engineers at an insurance company disagree about a connection between systems that an attacker might abuse. Rafael wants to cap how often it can be used. Ingrid wants to take it away entirely. Neither is certain.

Anthropic's guide on Zero Trust for AI agents has advice for this kind of uncertainty: "When in doubt, prefer a control that removes a capability over a control that throttles it." That favors Ingrid's option.

The advice follows from the guide's "impossible, not tedious" test, which asks whether a control makes an attack impossible or just tedious. The guide lists rate limits among friction-based mitigations that degrade significantly at scale, because agentic attackers have unlimited patience and near-zero per-attempt cost. It counts network paths that do not exist among the controls that survive the test.